**Claude Haiku 5.5 returns no text and stops at `max_tokens`**

*Short-answer endpoint, small `max_tokens`, and now the response ends with `stop_reason: "max_tokens"` before any text appears. Why?*

The limit was spent on thinking. On Claude Haiku 5.5, thinking counts toward `max_tokens`, and adaptive thinking is on even when the request doesn't set `thinking`. With a small limit, the model can use up the allowance before it writes any of the answer, and the response stops with `stop_reason: "max_tokens"`.

There are two fixes. You can raise `max_tokens` so that both the thinking and the answer fit. Alternatively, choose a lower level for `output_config.effort`, the setting that controls how much Claude Haiku 5.5 thinks; at a lower level it thinks less.